In a notebook companion for data analysts, a person watches Claude Fable 5.1 clean a dataset cell by cell and wants to interrupt when it heads the wrong way. The client already displays progress updates and the prompt has no line that silences the model, yet analysts still want more to follow.

Human-in-the-loop work like this, pair programming included, calls for a short system prompt line stating when user-facing text is wanted and what it should contain:

```text
Before you start, say in a line what you're about to do; brief updates while you work help the user follow along. Close with a short recap that stands on its own — what you found, what you did, and what's next — so a reader who only sees the last message has the full picture.
```

The recap also serves an analyst who steps away and returns at the end.